**Before I type `y`, can someone walk me through what `ant apply` printed?** *It's my first agent file and I'd rather understand the screen than guess.*

In an interactive terminal, `ant apply` (CLI 1.30.0 or later) shows a plan and waits. An excerpt:

```text
Resources will be created with
  credentials   API key (ANTHROPIC_API_KEY)
  host          api.anthropic.com
  organization  1b0c2a4d-6c1f-4f0e-9a57-2e8d1c3b4a5f
  workspace     wrkspc_01JwQvzr7rXLA5AGx3HKfFUJ

± Name                    Plan
+ ./agents/summarizer.md  create

Resources  + 1 to create

Apply these changes? (y)es / (n)o / (d)etails
```

The top block says where the Claude API resources will go: the credentials in use, the host, the organization and the workspace. Below it, each file gets one preview row with its planned action, followed by a total such as `+ 1 to create`. The last line is the approval prompt, where `d` shows details before you decide.